**Prompt caching (Claude API)**

Prompt caching is a Claude API feature that lets Claude reuse an already-processed prompt prefix across calls by storing it temporarily on the server side. The prefix is the unchanging content at the start of a request, such as a system prompt and tool schemas. Without caching, that content is reprocessed at the full input price on every turn. With caching, later calls read it at a fraction of the input rate. The reuse works only as long as the prefix block does not change.